**Reviewing buckets after a gap in storage events**

An `external_storage.failed` event that never reached you still leaves the bucket's status to read. Get the list of your buckets and go through those included in Anthropic's daily check. A `false` in `status.healthy` means you handle the bucket using the same steps as for a received storage event. A `status.last_checked_at` older than 2 days is something your Anthropic account team should hear about. This review is the storage part of a catch-up for organization webhooks, in beta on the Claude API.